**Q: My long responses sometimes stop at a limit partway through. Is there any way in the Anthropic Python SDK to pick up where they left off instead of starting over?**

Yes, as a beta. Version 2.25.0 of the Anthropic Python SDK, released on 2026-12-22, added support for resumption and server timeouts. To continue a response that stopped at a limit, send the `resumption-2026-10-08` beta and enable `resumption`. The related setting `server_timeout_minutes` sets how long the server works on a request.

That release shipped two more pieces of resumption support: a middleware called `BetaAutoResumeMiddleware`, and the ability for threads to resume a turn from its token. Be aware that `stop_details` in the beta types became a union in the same version, so check its type before reading a refusal's fields.